**Q: Which visual problems does the Formatting checklist in the anthropics/financial-services pitch-deck skill look for?**

In the Final Quality Checklist of this skill, which populates investment banking PowerPoint templates, the Formatting part includes these checks:

- Text is readable against all backgrounds, with sufficient contrast.
- Tables are actual table objects, not text lined up with pipe characters or tabs.
- Charts and tables fill their designated areas instead of appearing as thumbnails.
- Bullet formatting is consistent within each section.
- Font sizes match across boxes at the same level.
- No content extends beyond the slide boundaries.

On tables, the skill explains that columns made from separator characters will never align properly and cannot be formatted consistently. The same part of the checklist also rules out colored instruction boxes and placeholder boxes stuffed with data.